**One federation rule for the whole GitHub org seems tidy. `repo:your-org/*` only lets our own people in, doesn't it?**

It lets in more than that. In Workload Identity Federation for the Claude API, a federation rule decides which GitHub Actions runs can obtain an Anthropic access token. Used alone, a `subject_prefix` of `repo:your-org/*` covers every repository your organization has. With no `ref` constraint, `pull_request` runs triggered from forks match as well. Whoever is able to open a pull request against one of those repositories could walk away with a federated Anthropic token. Tighten the rule's `match` block to the smallest scope your use case permits, for example one branch of one repository:

```json
"match": {
  "subject_prefix": "repo:your-org/your-repo:ref:refs/heads/main",
  "audience": "https://api.anthropic.com",
  "claims": { "repository_owner": "your-org" }
}
```